A portfolio manager knows exactly what he wants to ask, for example how a company's margins moved over recent quarters, but he has to wait for an analyst to pull the numbers from a data provider. He would like to type the question himself and see where each answer came from.

Claude for Financial Services lets him do that. It uses Model Context Protocol (MCP) connectors, which link Claude directly to leading financial data providers such as Daloopa and S&P Global. Once a connector is set up, he writes his query in natural language and Claude responds with source citations he can check. His organization needs Claude for Financial Services and a valid license for each provider it connects, and the product's support includes technical setup assistance for MCP server configuration.